**The ClickUp Plugin for Claude: An Overview**

The Claude marketplace on claude.com carries a listing for a ClickUp plugin, offered with an "Add to Claude" link. The listing describes the plugin in one sentence: "Search, create, and retrieve tasks and documents, add comments, and track time through natural language commands." A natural language command is a request written in ordinary words, so a user states what they want done with a task, a document, a comment or a time record in everyday phrasing.

The plugin's capabilities are listed as tools, which are named operations. There are 13, given in this order:

1. getTaskById
2. addComment
3. updateTask
4. createTask
5. searchTasks
6. searchSpaces
7. getListInfo
8. updateListInfo
9. getTimeEntries
10. createTimeEntry
11. readDocument
12. updateDocumentPage
13. createDocumentOrPage

Two parts of the description map closely onto this list. The first is task work. Four tools carry the word "task" in their names: searchTasks, createTask, getTaskById and updateTask. They line up with the verbs search, create and retrieve, and updateTask adds a fourth action that the one-sentence description does not mention. Commenting has a single tool, addComment.

The second part is time tracking, which is covered by a pair of tools. One is getTimeEntries, named for retrieving time entries, and the other is createTimeEntry, named for recording a new one. Together, the four task tools, the comment tool and the two time tools account for seven of the plugin's 13 tools.